**Organization keys versus workspace keys in Claude API version `2026-10-21`**

An inventory script can still filter the Admin API's key list by `workspace_id`, but the keys that come back from list, retrieve and update calls no longer carry that field in API version `2026-10-21`. To sort them, check whether a key is organization-wide or tied to one workspace. Organization keys show `{"type": "organization"}` with no workspace ID, while workspace keys, default workspace included, give the actual ID. Both answers come from the `scope` field, with the ID at `scope.workspace_id`.